From February 16, 2027, an Auto mode action in Claude Desktop on 3P may be held until a user approves it, or may not run at all, when it needs a review and receives none. Sessions whose actions the model provider reviews continue to work as they did. The cause of this difference is the end of Claude Code's built-in safety check, which until that date reviews actions when the provider doesn't.